**Developer API key: why a Managed Agents agent shouldn't hold one**

A Developer API key lets a script confirm its own call in a Claude Managed Agents session with async tools, which removes the person from the approval. A Claude API access token has the same effect, so give the agent neither. A self-hosted worker has a parallel exposure: its AWS or Google Cloud credentials also let a script confirm its own call. Run tool calls in a place that can reach neither those credentials nor the cloud metadata server.